`computer_toolset_20260801`, the computer use toolset for Claude Opus 5.6, changes three things in an agent loop. The loop must process every `tool_use` block in a turn, because Claude Opus 5.6 can send several actions at once. The action is read from each block's `name` field, not from `input.action`. Each result has to echo the `toolset_name` of the block that it answers.